Noor runs a small genomics lab and wants her postdocs to get better at working with AI, but she can spare only an afternoon of their time. She asks a colleague whether Anthropic offers anything structured, and whether her staff would come away with a credential for their files.

Claude Academy has a course that fits the time she has: AI Fluency for Scientists, which is in beta. It is a structured program that teaches how to approach one's work in an AI-fluent way. It has 40 lessons and takes about 3 hours, so an afternoon covers it.

On the credential, Noor should set expectations with her team in advance. AI Fluency for Scientists (beta) offers no completion badge, so finishing all 40 lessons will not produce one.